On a museum ticketing project, Halima finds herself explaining the same background to Claude Code again and again: which folder holds the pricing logic, what the team calls its membership tiers, and which old module is off limits. She considers packing all of it into a custom output style, the kind of instruction set that fixes Claude's role, tone, and response format for a session.

That is the wrong container. What Claude should know about a project goes in CLAUDE.md. An output style governs how Claude responds and works with her, for example briefly or with explanations attached.

Halima therefore writes the folder layout, vocabulary, and module notes into CLAUDE.md, and picks an output style only if she wants the manner of the replies to change. Should she need a command blocked every time, that third need calls for a hook.